**I'm new to this field, so forgive the basic question. When Anthropic's data team passes firefighting to Claude, is the goal just to close incidents faster?**

That isn't the goal Anthropic gives. In its on-demand webinar "Claude Code for Data Engineering", Anthropic describes the benefit of handing much of the reactive work to Claude as "freeing engineers for the higher-level architecture that prevents these issues in the first place." The emphasis is on what the engineers do with the time they recover. With Claude taking on much of the response to broken pipelines, stale data and similar problems, people on the team can turn to architecture, which is the design work that keeps those problems from arising.